# Four misconceptions about memory sync on self-hosted workers

The following beliefs cause bugs in Claude Managed Agents (beta) deployments where a self-hosted worker keeps memory stores in sync with a sandbox.

**"The worker syncs every 15 seconds."** Fifteen seconds is the default sync interval, which is a minimum spacing and not a schedule. The worker looks at the interval only after a call to a tool that runs in the sandbox, for instance `bash`, `read` or a custom tool. The call need not concern memory. If enough time has passed since the last sync, the worker brings changed memories down to disk and sends the agent's changed files up.

**"An idle session catches up with the store."** When a session goes idle, an SDK worker (`EnvironmentWorker`) uploads changed files at once, and it performs no downloads or deletions. Absent tool calls, the next sync is the final one. An edit made in session A appears in running session B only after each has synced, so no fixed delay can be promised.

**"Everything under `/mnt/memory/` gets saved."** Only the store directories are synced. The worker's file tools reject writes to other paths under `/mnt/memory/`. A shell command may leave a file there, but that file never reaches a store, and the area should not be treated as scratch space.

**"Turning memory off is harmless, because the agent will know it has no stores."** Setting `memory_sync_interval` to `None` in Python, `memorySyncIntervalMs` to `null` in TypeScript or `MemorySyncInterval` to `-1` in Go disables memory support. The worker then skips both downloading and syncing. A session with attached stores runs without them, and its system prompt still describes them. Reserve this setting for workers whose sessions attach no memory stores.